Organization discovery shows up in the Claude signup flow when the work email address entered matches a discoverable Team or Enterprise organization. The person can join or carry on with a personal account. What happens after choosing to join depends on the approval mode. With instant approval, the person is added right away. Where admin approval is required, the admin receives a request, and the requester may continue with a personal account until it is approved or denied, but only if "Restrict organization creation" is disabled.